**When agent usage isn't attributed to an end customer**

Sending an end customer's user profile ID has no attribution effect if the work runs in a Claude Managed Agents session. User profiles on Claude Platform let Anthropic distinguish each end customer's traffic, normally through the `anthropic-user-profile-id` header, but these sessions don't act on that header. If your product delivers service to end customers this way, the next step is to contact your Anthropic account team about your use of Claude Managed Agents.